Two engineering consultancies have merged, and Pieter, who administers Greenhouse for the combined firm, must rename several offices, revise departments and switch off accounts for staff who have left.

Claude can approach this through the bulk update and user-management tools of the official Greenhouse MCP server. The Claude marketplace listing names these:

```
bulk_update_users
bulk_update_departments
bulk_update_offices
bulk_update_openings
bulk_update_custom_field_options
bulk_update_blocked_spam_sources
bulk_activate_users
bulk_deactivate_users
bulk_revoke_permissions_users
```

Pieter's office changes correspond to `bulk_update_offices`, his department revisions to `bulk_update_departments`, and the departed staff to `bulk_deactivate_users`. Separate tools activate users or revoke their permissions in bulk, and others update openings, custom field options and blocked spam sources. He describes each change to Claude in plain language.